An engineer at a retailer adds a new price-comparison site to the allow list of an internal market-research tool. The domain is well formed, yet the Claude API rejects the request. A colleague had earlier configured domain restrictions for the whole organization.

Two layers apply to Claude's web tools. One is the request-level `allowed_domains` field on the tool object. The other is the set of organization-level restrictions configured in the Claude Console. They work together, and a request cannot widen what the organization permits.

Every entry in the request's `allowed_domains` has to fall within the organization's allowed list; an entry outside it produces a validation error. If the request allows a domain that the organization blocks, the API returns a `400` error naming the entries in conflict. The engineer either removes the offending domain from the request or has the organization's setting changed in the Claude Console.